At a research hospital, the IT manager has three requests on her desk: a team wants Claude in its Slack workspace, a communications officer wants Anthropic's design product, and a lab wants the science one. The hospital uses a HIPAA-ready Claude Enterprise plan with the HIPAA configuration applied to Claude Code (local mode) and Claude Cowork (local mode).

The Slack request cannot be met, because Claude Tag, which works in Slack, is not available while the configuration is applied. The other two are up to an Owner. Claude Design (claude.ai/design) and Claude Science, which is in beta, are off until an Owner turns them on in Organization settings. Her replies should carry one caution: Anthropic's Business Associate Agreement (BAA) doesn't cover Claude Tag, Claude Design or Claude Science.